Viewing Zoom webhook settings and changing them call for different scopes, according to the webhooks subscriptions reference in the partner-built Zoom plugin for Claude (Anthropic's `knowledge-work-plugins` repository). An integration that looks at its webhook configuration needs the read scope, `webhook:read:admin`. One that modifies the configuration needs the write scope, which the reference's "Required Scopes" table names as `webhook:write:admin`.